**How to redeem fallback credit with the Claude Python SDK**

These steps retry a refused Messages API request on a second model while claiming fallback credit, the beta discount that avoids paying to cache a conversation twice.

1. Make both calls through `client.beta.messages.create` with `betas=["fallback-credit-2026-07-01"]`. The first request needs the beta just as the retry does.
2. Inspect `stop_details` on the response. A `type` of `"refusal"` marks a refused request.
3. Read the token from `stop_details.fallback_credit_token`.
4. Within 5 minutes, send the same request to a permitted fallback model, passing the token as `fallback_credit_token`.

A single helper keeps the two calls consistent:

```python
client = anthropic.Anthropic()
messages: list[BetaMessageParam] = [
    {"role": "user", "content": "How do I prevent buffer overflows in C?"}
]


def send(
    model: str, messages: list[BetaMessageParam], token: str | None = None
) -> BetaMessage:
    return client.beta.messages.create(
        model=model,
        max_tokens=1024,
        cache_control={"type": "ephemeral"},
        messages=messages,
        fallback_credit_token=token or anthropic.omit,
        betas=["fallback-credit-2026-07-01"],
    )


response = send("claude-opus-5-5", messages)
details = response.stop_details
if details and details.type == "refusal":
    token = details.fallback_credit_token
    response = send("claude-opus-4-8", messages, token)
print(response.model)
```

The first call goes to `claude-opus-5-5` and the retry to `claude-opus-4-8`. The expression `token or anthropic.omit` leaves the parameter out whenever there is no token, which covers the first call. It also covers refusals that come back without a token, which does happen. Be aware that a retry sent with no token can run server tools a second time and bill them again.